Startup founder Wei notices that his Claude pipeline spending climbed after teammates began leaving vague requests like "clean this up". Some jobs ran a long time, and several ran at once.

Claude Code for GitLab CI/CD, a beta integration maintained by GitLab, costs both runner minutes and API tokens, and three habits reduce the bill. First, specific `@claude` commands avoid unnecessary turns:

```text
@claude fix the TypeError in the user dashboard component
```

Second, each run should have appropriate limits. The CLI flag `--max-turns` caps the number of back-and-forth iterations, while GitLab's job-level `timeout` keyword caps total execution time:

```yaml
timeout: 30m
```

Third, limiting concurrency controls how many runs proceed in parallel. Wei adds both limits to the Claude job in `.gitlab-ci.yml`, restricts parallel runs, and asks the team to name the bug or feature in each mention.